**Q: I've been reading through the math check-for-understanding skill in Anthropic's k12-teacher-skills repo. Wouldn't it be smarter for Claude to read the verification rules up front so it writes better items the first time?**

The `k12-check-for-understanding` skill forbids exactly that. Step 6 (Verify) starts only once both files, the student check and the teacher guide, exist, and Claude is told not to open `references/verification.md` during Step 4 (building the check) or Step 5 (output). The skill's reasoning is that the file is a gate on the written artifact, not build guidance. In its words, reading it early "turns it back into a checklist you tick against what you meant to write."